**What a `null` fallback credit token means**

A `null` token in a refusal means that there is nothing for the retry to redeem under Claude's fallback credit beta (`fallback-credit-2026-07-01`). The most common cause is a request that read nothing from the cache, although it is not the only possible one. A `null` value differs from a missing field, which calls for sending the beta on the first request. In both situations the retry can still go ahead: it is sent without a token.